**Sending a message to Claude over HTTP**

*Building a chat feature. Which Claude API endpoint sends Claude a message?*

Use the Messages API, the part of the Claude API that sends messages to Claude for conversational interactions. The method and path are:

```
POST /v1/messages
```

With the base address, the full URL is `https://api.anthropic.com/v1/messages`. Two neighbouring endpoints share the path prefix and do different jobs: `POST /v1/messages/count_tokens` counts a message's tokens before sending, and `POST /v1/messages/batches` processes large volumes of Messages requests asynchronously. The conversational exchange in your chat feature goes to plain `POST /v1/messages`.